`run_evaluation` is the entry-point Python function in the Claude Cookbook "Tool evaluation" notebook, published September 10, 2025. It accepts two arguments. `eval_path` is a string holding the path to an XML evaluation file, and `tools` is a list of tool definitions, each one a dictionary. The function runs every task in the file against those tools and returns a formatted report as a single string.

```python
def run_evaluation(eval_path: str, tools: list[dict[str, Any]]) -> str:
    """
    Run evaluation with provided tools using a simple loop.

    Args:
        eval_path: Path to XML evaluation file
        tools: List of tool definitions to use for evaluation

    """
```